Tenant isolation is the control in the Anthropic Cyber Defender Program Requirements that keeps customer data separate, and it applies to a Constrained Offering at the Specialized Access tier. The Customer, an organization approved through the Cyber Verification Program, must logically isolate each Approved End Customer's Inputs, Outputs, files, artifacts and model context from those of every other Approved End Customer. Model context includes any session, memory, cache, retrieval index, and tool or agent state used with a Program Model. The requirement appears in version 1.0, effective November 16, 2026.